**`id` or `skill_id` in the delete response?**

*Our code has always read `id` from the response when it deletes a Skill through the Claude API. I assumed that was the canonical field and `skill_id` was something extra. Are they different values?*

They hold the same value, but you have the preference backwards. In the `DeletedSkill` object returned by the Claude API's Delete Skill endpoint (`DELETE /v1/skills/{skill_id}`), `id` is the deprecated field and `skill_id` is the one to use. Since `id` always equals `skill_id`, switching changes nothing about the value your code receives:

```json
{
  "id": "skill_01JAbcdefghijklmnopqrstuvw",
  "skill_id": "skill_01JAbcdefghijklmnopqrstuvw",
  "type": "skill_deleted"
}
```

Update the line that reads `id` so that it reads `skill_id`.